**Recording what a Python MCP tool is doing**

To report progress from inside a tool without damaging a STDIO-based Model Context Protocol (MCP) server, a Python developer needs messages to go to stderr rather than stdout. `print("Processing request")` fails that test, as its default target is stdout and it would corrupt the JSON-RPC messages. `logger.info("Processing request")` passes it. The `logger` object comes from the standard library `logging` module, with each module creating its own.

```python
import logging

logger = logging.getLogger(__name__)

# Bad (STDIO)
print("Processing request")

# Good (STDIO)
logger.info("Processing request")
```